The `type` field in the response of the Claude API's Delete Workspace Member endpoint (beta) states the deleted object type. For Workspace Members, meaning users who belong to a workspace, its value never varies: it is always `"workspace_member_deleted"`, which is also the field's default. The field is returned alongside the `user_id` and `workspace_id` strings after a user is removed from a workspace.